For two months a research associate's protein has failed to express, and he has trouble explaining the situation without retelling the whole project.

The "Troubleshoot a Problem" option of the scientific-problem-selection skill gives that conversation an order. The skill is part of the bio-research plugin in Anthropic's anthropics/knowledge-work-plugins repository. Claude opens with: "Tell me a short version of your problem (1-2 sentences or whatever is easy)." Its summary, no more than one paragraph, notes the context of the project, rephrases the problem to highlight its core essence so that he knows the situation is understood, and raises additional questions that seem important to discuss.

Claude next asks for three details, however brief: the overall goal of the project (if it has not been discussed before), what exactly went wrong, and his current ideas for fixing it.